**Writing `permission_policy` out in full**

`permission_policy` sits inside a toolset's `default_config` in a Claude Managed Agents agent file. To change or reset it with the Anthropic CLI's `ant apply` (2.18.0 or later), spell out the complete value you want, even when that value is the default. Deleting the key or writing `{}` is not the way to do it. The rule covers keys inside fields generally, including `default_config` itself. `metadata` is the exception, where deleting a key removes it.

```yaml
tools:
  - type: agent_toolset_20260401
    default_config: {permission_policy: {type: auto}}
```